A synthetic biology researcher's robot log has one line each time liquid is drawn up and another each time it is released. Her first conversion copied that layout, producing two records for every movement of liquid.

The instrument-data-to-allotrope skill in the Bio-Research plugin (anthropics/knowledge-work-plugins) treats that as wrong. Its field classification guide says that for liquid handlers, one measurement in the Allotrope Simple Model (ASM) represents a complete transfer, aspirate plus dispense. Separate records with a `transfer type` of "Aspirate" and "Dispense" should become a single record whose `sample document` names both wells and both plates:

```json
{
  "measurement identifier": "TRANSFER_001",
  "sample document": {
    "source well location identifier": "1",
    "destination well location identifier": "2",
    "source well plate identifier": "96WP001",
    "destination well plate identifier": "96WP002"
  },
  "aspiration volume": {"value": 26, "unit": "μL"},
  "transfer volume": {"value": 26, "unit": "μL"}
}
```